The emit ring buffer is an in-memory store that MCP server SDKs SHOULD provide, according to the non-normative SDK guidance of SEP-3415 (MCP Events Extension, created 2026-10-05). It retains a bounded window of emitted events for each event type, and the bound can be configured by time, by count or by both. When a client sends `events/poll`, the request/response delivery method, for an emit-only event type (one declared without a check function), the result is read from this buffer.